**Is `status: "running"` valid only on the immediate reply?**

*I understood it as a one-time switch that turns a call async, and nothing more.*

It has a second use. With async tools on the Claude Messages API, the value can appear on both kinds of `tool_result` block:

- On the first result, the one in the `user` message right after the call, it makes the call an async call.
- On a late result, which is any later result for that same call, it makes a progress update.

The effect on the call's state is identical in both positions: the call stays open. Only a block without `status: "running"`, called a final result, ends it. Use Claude Opus 4.8 or a newer model, because an older one returns a 400 error for a running result or a late result.